**Workplan item fields in integration-management**

In the tracker of `integration-management`, a post-closing M&A skill in Anthropic's claude-for-legal repository, each workplan item records who owns it, its workstream, its priority, the basis for its deadline and its status. It also has fields for a blocker and for another item it depends on.

```yaml
owner: "[legal-owns / legal-supports]"
workstream: "[legal / hr / it / finance / real-estate / other]"
priority: "[critical / high / medium / low]"
deadline_basis: "[pa-obligation / regulatory / best-practice]"
status: "[not_started / in_progress / complete / blocked / deferred]"
blocker: "[description or null]"
depends_on: "[item id or null]"
```